Staff at a small insurance brokerage copy claim details out of a database and paste them into prompts by hand. Their developer, Tomás, wants Claude to ask for a record itself when it needs one.

A custom tool on the Claude API fits this. A tool is defined as a dict with three keys: `name` identifies it, `description` says what it does, and `input_schema` is a schema for the arguments it takes. In Python:

```python
TOOLS = [
    {
        "name": "get_claim",
        "description": "Retrieve the full claim record.",
        "input_schema": {
            "type": "object",
            "properties": {
                "claim_id": {"type": "string", "description": "Claim ID"}
            },
            "required": ["claim_id"],
        },
    }
]
```

Tomás passes the list of such dicts in the `tools` parameter, as `tools=TOOLS`. The definition only describes the lookup, so he also writes the function that queries the database.